Changing an escalation contact, a risk posture, a portfolio scope or a brand protection strategy in the IP Legal plugin does not require repeating the full cold-start interview, which is the interview that learns a user's intellectual property practice and writes their practice profile. This Claude marketplace plugin instead provides a guided way to alter a single part of the profile, through its skill named `customize`.